`after_id` and `before_id` are the cursor parameters of the Activity Feed in Anthropic's Compliance API, and a request may set only one of them. Passing a response's `last_id` as `after_id` fetches the next, older page. Passing `first_id` as `before_id` goes back to the previous page. Paging ends when `has_more` is `false`; a page with fewer than `limit` activities may still report `true`.

```bash
# LAST_ID is the last_id from the previous response.
curl --fail-with-body -sS -G \
  "https://api.anthropic.com/v1/compliance/activities" \
  -H "x-api-key: $ANTHROPIC_COMPLIANCE_ACCESS_KEY" \
  -H "anthropic-version: 2026-10-21" \
  --data-urlencode "limit=2" \
  --data-urlencode "after_id=$LAST_ID"
```